Expect permission requests and offers to continue to mostly vanish, but not the ending where Claude Fable 5.2 lists remaining work and stops. Anthropic observed this split when it replayed recorded agentic coding sessions at `medium` effort. Sessions closing with unfinished yet continuable work dropped by about half, at a price of roughly 30 percent more output tokens. What produced the change was a version of the "Finishing work" text, a system prompt addition telling the model not to stop while it owes work.